Open runs outlive the off switch. When you disable dynamic workflows (beta) in self-hosted Claude Managed Agents, any workflow run already in progress keeps going to completion unless you end it individually. The switch itself is a YAML entry that belongs in the settings file. Don't put it in `.env`. Add these lines and apply the change:

```yaml
workflows:
  enabled: false
```